Matching a denial in the Activity Feed to the decision your own system made requires a value present on both sides. With Inference hooks, available only to Claude Enterprise organizations, each `inference_hooks_request_denied` activity includes an identifier that your AI security server (the service issuing allow or deny verdicts) sent back. Save that identifier alongside every verdict you return and the join becomes possible. The identifier is `reference_id`.